A newly hired plant manager will be reading a machine-efficiency figure aloud at the morning meeting, and she wants to know what gets verified before that figure reaches her. Her plant uses the `daily-production-report` skill of the Claude for Manufacturing plugin, and the figure is OEE, calculated as Availability × Performance × Quality.

The skill's reference file, `reference/oee.md`, lists five sanity checks to run before reporting:

1. Each component is within 0–100%.
2. The composite is within 0–100%.
3. Total count equals good plus scrap plus rework.
4. Run time is not greater than planned production time.
5. Every asset in the plan appears in the output.

The same file explains the stakes: everyone in operations knows this number by heart, so a wrong OEE destroys trust in the whole report, and "a supervisor who sees 91% on a bad week stops reading."